The head of a family office has just had her Clear Street accounts linked to Claude and sits in front of an empty chat box, unsure how to phrase a first question.

The marketplace listing for the Clear Street Studio connector gives four example prompts, all in plain language:

- "What are my largest positions across all accounts today?"
- "Show me yesterday's filled orders in account ABC123."
- "Summarize P&L for my entity this month."
- "Is TSLA on the easy-to-borrow list, and what locates do I have open?"

They cover positions, orders, P&L (profit and loss) and securities lending, where the connector checks locate orders and the easy-to-borrow list. She can swap in her own account identifier or ticker. Answers are limited to what her Studio permissions allow, and the connector is read-only.